**`hooks` in a marketplace plugin entry**

The `hooks` field of a plugin entry in Claude Code's `marketplace.json` does not yet support two forms: a file path and an array. `claude plugin validate` reports either one against `plugins[i].hooks` with this message:

```text
The file-path and array forms are not yet supported in a marketplace entry
```

The level varies. It is a Warning, except when the message says that the plugin won't load, in which case it is an Error.